As an alternative to installing through npm, a web page can pull Zoom's ready-made video chat components from a CDN with two tags, one for the CSS file and one for the JavaScript file. The object that the page then reads, `window.UIToolkit`, is the Zoom Video SDK UI Toolkit. This markup comes from the Zoom plugin in Anthropic's knowledge-work-plugins repository:

```html
<link rel="stylesheet" href="https://source.zoom.us/uitoolkit/2.3.5/videosdk-zoom-ui-toolkit.css" />
<script src="https://source.zoom.us/uitoolkit/2.3.5/videosdk-zoom-ui-toolkit.min.umd.js"></script>
<script>
  const uitoolkit = window.UIToolkit;
</script>
```